**Does a background compaction request count toward my rate limits?**

*I thought that since the summary runs "in the background," it wouldn't be metered like my normal Claude API traffic. True?*

That's mistaken. "Background" describes how your application schedules the call: it sends the compaction request and lets the conversation continue instead of waiting for the summary. As far as rate limits go, the compaction request is counted like any other request. There is also a concurrency effect to plan for. While the summary is being written, your application has two requests open together, the compaction request and the one for the conversation. Background compaction is in beta under the header `compact-2026-09-04`.